Message objects in the Claude API PHP SDK for API version `2026-10-21` belong to a user, assistant, or system class, and none of them counts as a `MessageParam`. A signature that still names the old class, whether for an argument or for a return value, makes PHP throw a `TypeError`. The replacement is the union type `UserMessageParam|AssistantMessageParam|SystemMessageParam`:

```php
function send(UserMessageParam|AssistantMessageParam|SystemMessageParam $message): void {}
```